An endpoint manager at a construction company has Conditional Access policies that require a managed device and token protection. The fleet is mostly Windows and Mac, with a few Linux workstations, and employees need to sign in to Microsoft Foundry from the desktop app.

In Claude Desktop on 3P (Claude Desktop configured for a third-party inference provider), the broker flow can satisfy Conditional Access device and token-protection policies. He sets `inferenceFoundryAuthFlow` to `broker`, and sign-in runs through the operating system's Microsoft identity broker: Web Account Manager on Windows or Company Portal on macOS. Users see the native account picker, and nothing opens in the browser.

He must add the broker's redirect URIs to the Entra ID app registration, and each device must meet the broker's platform requirements. The broker flow does not work on Linux, so those workstations can't use it.